Require trusted devices is a setting under Remote sessions on the Capabilities page, within Organization settings in claude.ai. While it is on, a private project that someone creates on a trusted device can start out protected, meaning usable only on devices registered as trusted. Protection applies to projects in the new projects experience and persists if the setting is later switched off. The beta project tag endpoints return `404` for a protected project's tags.